**Stopping a wrong sentence under a correct chart**

A control chart can be right while the sentence beneath it is wrong. This happens when the limit is calculated in code but the comparison, how many times over the limit a measurement is, gets worked out from memory. The remedy is to have one piece of code produce the limits, the measured value and the multiple, to print all three in a figures block, and to make the narrative quote that block. Claude receives this instruction from root-cause-capa, the root cause investigation skill in Anthropic's Claude for Manufacturing plugin.